**Sharing sound along with a screen in a Zoom web app**

When other participants need to hear system or tab audio as well as see the shared screen, the share has to be started with audio turned on. One browser condition applies: sharing audio needs user interaction, known as a user gesture. The Zoom plugin in the anthropics/knowledge-work-plugins repository documents how this is done in the Zoom Video SDK for Web, where the media stream (`stream`) receives a preview canvas and an options object through `startShareScreen`:

```javascript
await stream.startShareScreen(canvas, { audio: true });
```